**Common Room connector for Claude: what can I filter contacts by?**

Four things are named in Common Room's Claude marketplace listing: segment, role, lead score and website visits. The connector can both filter and sort contacts on these, so you can narrow a set of people down and also put them in order. As an example, you could ask Claude to show only the contacts in one role, or to sort contacts by lead score so that the highest-scoring people come first. These contact criteria differ from the ones that the connector uses for prospect lists of net-new companies, which are industry, size, tech stack and location.